Changing models is not an edit to a Claude API conversation, and the preserved-thinking migration tooling reflects that in its output. Where two consecutive requests differ in `model`, the diff script gives the pair a marker of its own instead of a MISMATCH. Thinking blocks dropped because the current model can't read them are counted by the probe at two levels, apart from prefix breaks. The marker from `prefix_diff.py` is `model_switch=A->B`; the probe's fields are `model_drops=N` per turn and `model_drop_turns` per conversation.